# Worked example: a repository with twelve plugins

A team keeps twelve plugins in one GitHub repository, each in its own folder, and wants all of them listed in Anthropic's directory. Every plugin folder is a separate submission in the developer portal at claude.ai/directory/manage, so the team needs twelve submissions.

**Counting against the limit.** An organization can create at most 10 submissions in any 24-hour period. That morning a teammate saved one draft and created another submission that was then withdrawn. Both count, which leaves eight more for the period. After those eight, the portal shows **Daily submission limit reached**, and the remaining plugins have to wait.

**Finishing the draft.** The saved draft covers the folder `plugins/reports`. An organization can hold only one submission per repository and folder, so the team opens the draft from **Submissions** and continues it rather than starting a second one.

**Submitting.** Each time someone selects **Submit for review**, the directory scans the newest commit on the tracked branch or tag, meaning the one it follows for new versions. The scan validates the plugin against the directory's rules again and runs a security scan.

**Reading the results.** For each plugin, the team opens it from **Submissions** and looks at the **Versions** tab, which lists every scanned commit with the result of its checks. Suppose three outcomes appear. One version passes every check and can be published. Another is held for a reviewer and can go live only once an Anthropic reviewer has read and cleared it. A third doesn't pass, and the portal lists the rules it breaks. Whenever the newest version isn't live, the plugin's page gives the reason.